Client authentication is how a confidential client, an OAuth app with a back end, identifies itself in signing in with Claude (beta). The app's **Client authentication** tab in the Claude Console offers two methods, and the app uses one of them. The first is a client secret, which you create in the Console. The second is a client assertion (`private_key_jwt`): a short-lived signed JWT, issued to the back end by an identity provider, that proves a request to `auth.claude.com` comes from the app.